Darnell's editor plugin tells a third-party Model Context Protocol (MCP) server which project folder he has open, yet the server keeps reading files elsewhere. He assumes the server is violating the protocol and starts writing a bug report.

The plugin is using MCP Roots, and the server's behavior is permitted. Roots gives a server "informational guidance" about which directories or files it should operate on, and servers are not required to respect it. SEP-2577, a Final MCP proposal created on 2026-04-14, deprecated Roots for that vagueness, for low adoption (few clients implemented it and few servers relied on it), and because alternatives overlap with it.

Darnell should not count on Roots to confine a server. Roots still works during the deprecation period, but tool parameters, resource URIs, server configuration and environment variables are more explicit ways to supply working-directory context.